Before a community legal skill reaches a lawyer's environment through Claude for Legal, it has to go through a trust check, and that check is mandatory. The same trust layer watches skill registries, pins updates by SHA and supplies a QA framework invoked with `/legal-builder-hub:skills-qa`. All of this belongs to the plugin that finds and installs community skills in Anthropic's anthropics/claude-for-legal repository, called `legal-builder-hub`.